For a tunnel whose domain is `abcd1234.tunnel.anthropic.com`, the proxy's server certificate in the Claude Platform MCP tunnels quickstart (research preview) names that domain and `*.abcd1234.tunnel.anthropic.com`. It is also marked for `serverAuth` and carries an authority key identifier of `keyid,issuer`. With the domain filled in, the three settings read:

```text
subjectAltName = DNS:abcd1234.tunnel.anthropic.com,DNS:*.abcd1234.tunnel.anthropic.com
authorityKeyIdentifier = keyid,issuer
extendedKeyUsage = serverAuth
```

The file that holds them, and that is passed to OpenSSL at signing, is `data/tls.ext`.